**Claude Opus 5.6 is called a "Covered Model." What does that label change when I use it on Bedrock?**

It brings a data retention requirement. Covered Models on Amazon Bedrock, a group that includes Claude Opus 5.6, require 30-day data retention unless you qualify to use them with zero data retention. Qualifying has to be confirmed: until Anthropic or AWS confirms that your account can use Claude Opus 5.6 with zero data retention, the model runs only in a Bedrock data retention mode that retains prompts and responses, `aws_review` being one example. Anyone who needs zero data retention should ask their account team whether they qualify.